**Choosing a workflow for risky or bulk Skill tasks**

Some jobs given to an Agent Skill (a directory of instructions and scripts that Claude uses) process many items as a batch. Others make destructive changes, must satisfy complex validation rules, or carry high stakes. Each of those four conditions is a reason to have Claude write its plan to a structured file and run a validation script on it before acting. The name for that workflow is plan-validate-execute.